**Incident review: a package host ended up on a block entry**

*Context.* A team at a Claude Enterprise organization manages its Claude Tag Bundles partly in claude.ai and partly through the Claude Tag API, which is in beta. The Compliance API was on the whole time, so the Activity Feed recorded changes from both places.

*What was reported.* On Tuesday an engineer noticed that `packages.example.com` was listed on a domain entry meant for unwanted hosts. Nobody remembered adding it.

*Investigation.* In event names, a domain entry counts as a proxy rule, so the reviewer looked for `ccr_agent_proxy_rule_updated`. One event from Monday listed the package host in `hosts` and had `action` set to `deny`, the value that marks a block entry.

That event alone couldn't prove that Monday's change added the host. Both `ccr_agent_proxy_rule_created` and `ccr_agent_proxy_rule_updated` describe the entry as it stands once the change is done. The reviewer copied the event's `rule_id` and found the previous event carrying the same value. Its `hosts` list lacked the package host and had not been cut, which placed the addition on Monday.

*What the feed couldn't settle.* The team also asked whether someone had reworded the entry's path patterns. Both events showed `path_pattern_count` as 3. That field holds only the number of patterns, and no rule event contains their text, so rewriting one pattern leaves the two events matching on this point. The reviewer read the domain entry itself to get the current wording.

*Follow-ups.*

1. Remove the package host from the block entry.
2. Add a runbook step to pair each rule event with its predecessor by `rule_id`.
3. Add a second step to read the domain entry whenever path text matters.